**The `--stream` flag of the `ant` CLI**

`--stream` is a flag for `ant messages create`, the `ant` CLI command that sends a Claude Messages API request. With the flag present, the response is streamed incrementally. It is combined with `--model`, `--max-tokens` and `--message`, as in this request to Claude Opus 5.6:

```bash
ant messages create --stream \
  --model claude-opus-5-6 \
  --max-tokens 1024 \
  --message '{role: user, content: "Hello"}'
```